Blank Metal, an AI-native engineering firm, built a set of internal Claude skills, reusable packaged solutions, to remove friction points that would slow its team. Chief Revenue Officer Elli Rader told Anthropic that anything that can be packaged into a reusable skill gets shared across the organization. The firm's brand voice and visual guidelines are embedded through skills, so decks, docs and deliverables produced in Claude Cowork align automatically. The team also builds artifacts, dashboards and HTML-based visualizations for client presentations.